A wholesale flower delivery driver has been wary of asking an AI for addresses, because he fears it might produce a street number or a distance from recollection that turns out wrong. He wants to know where the answer would come from. Mapbox's listing for the Mapbox connector in the Claude marketplace addresses this under the heading "Location answers you can trust." According to the listing, addresses, places, coordinates and distances "come from live Mapbox data instead of the model's memory." With the connector added, when he asks Claude for a florist's address or the distance to it, the listing says that information is drawn from Mapbox's live data.